**In Claude Managed Agents, what's the difference between `auto`, `always_ask`, and `always_allow` on a custom tool?**

These are permission policy values. Claude Managed Agents added permission policies to custom tools on December 9, 2026.

- `auto` has the server check each call.
- `always_ask` lets you approve each call yourself.
- `always_allow` is what API responses began showing, from that date, on custom tools that have no policy.

Whichever policy you pick, your application has a job to do: it must run only the calls that are allowed.

There was also an upgrade step for users of the `ant` CLI. Because responses started including `always_allow` on custom tools without a policy, the release note said to update `ant` before your next `ant apply`.